"Tool-agnostic" is how the CONNECTORS.md file of the Engineering plugin in anthropics/knowledge-work-plugins describes plugins. The term means that workflows are written in terms of tool categories, such as source control, CI/CD and monitoring, rather than specific products. The plugin's `.mcp.json` file does pre-configure specific MCP servers. CONNECTORS.md adds, however, that any MCP server in the same category works, so the pre-configured servers are not the only choice.